# Runbook: removing Anthropic's grants from an EFS Google Cloud bucket

Customer-owned storage for Enterprise Frontier Safeguards (EFS, in beta) on Google Cloud is built from a Terraform setup file, which grants Anthropic's accounts access to your bucket. Use this runbook after all workspaces are off the bucket, new objects have stopped arriving, and your Anthropic account team has confirmed that Anthropic is done with it.

1. Confirm that no pipeline still applies the setup file, since each `terraform apply` puts Anthropic's grants back.
2. Confirm that the setup file sits with its Terraform state. If the file is missing, Terraform plans to destroy all that remains in the state, and `prevent_destroy` offers no protection.
3. Run a targeted destroy, substituting the values from your last apply:

```bash
terraform destroy \
  -target=google_storage_bucket_iam_member.object \
  -target=google_storage_bucket_iam_member.list \
  -target=google_storage_bucket_iam_member.bucket \
  -target=google_storage_bucket_iam_member.review_object \
  -target=google_storage_bucket_iam_member.review_bucket \
  -var "project_id=acme-claude-storage" \
  -var "project_number=123456789012" \
  -var "organization_id=8a3f2c1e-5b7d-4e9a-a1c6-2f4e8d0b7c35" \
  -var "bucket_name=acme-claude-retention" \
  -var "region=us-east5"
```

4. Read the plan before approving it. An acceptable plan has no additions and no changes, and the only resources that it destroys are of type `google_storage_bucket_iam_member`.

The five targets limit the destroy to Anthropic's grants. Turning off the encryption key doesn't achieve the same result, because Anthropic's accounts keep the ability to list and delete.